**No custom template supplied. How does clinical-trial-protocol pick one?**

Step 2 (Clinical Protocol Foundation) of the clinical-trial-protocol skill in Anthropic's anthropics/healthcare repository falls back to the `assets/` directory, where Claude lists all `.md` files. The outcome depends on how many it finds. With exactly one template, Claude uses it automatically. With several, it asks "Multiple templates found. Please select:" followed by a numbered list, and records the user's choice. Both cases store the template's path in `protocol_template` along with this value:

```
"template_source": "directory"
```

If no templates are found and the user did not provide one either, the subskill displays an error and exits.